A drop from $0.70 to $0.56 per run came with a change in tool use during Anthropic's August 2026 triage measurement on Claude Sonnet 5. In the pricier runs the agent called `issue_read`, a tool of a public GitHub MCP server, 3 or 4 times apiece. In the cheaper runs it called no tool from that server, and no tool search tool was included in the requests of either arm. Scores matched at 17, 16 and 16 correct of 20. The 20% saving came from deferring the toolset of the server attached through the MCP connector.